The last time Kwame released his Claude Code plugin, a stray comma slipped into `hooks/hooks.json`, the file that defines the plugin's hooks (actions tied to session events). Users told him that the **Errors** tab of `/plugin` showed a hook load failure. Since then he has reread the file line by line before every release.

Claude Code has a command for this check. Before publishing, Kwame runs it in his shell and points it at the plugin's directory:

```shell
claude plugin validate <plugin-directory>
```

The command catches a JSON syntax problem in `hooks/hooks.json` while the plugin is still on his machine. Invalid JSON is one of the problems behind messages such as `Couldn't load hooks from <path>`, `Failed to load hooks from <path>`, and `Hook load failed`, so fixing it first spares users those errors. The same command also warns about an unquoted `${CLAUDE_PLUGIN_ROOT}` variable in a hook's shell-form command.